Sofia writes help articles for a mobile app and uses Claude Code to draft them from screenshots. After a long day of attaching images, her session stops with a `Request too large` error. She doesn't want to throw away the conversation, and scrolling back to remove each picture sounds tedious.

First she checks the message for the phrase `compacting cannot make it fit`. It isn't there, so the fix is a single command at the Claude Code prompt:

```text
/compact
```

Besides summarizing earlier turns, `/compact` drops accumulated images and attachments, which brings down a request that exceeded the API's 32MB limit. Had the phrase been present, compacting would not have been enough, and she would have needed to press Esc twice to step back past the large turn, or run `/clear`.